**I avoid asking Claude Code to run slow builds because it kills anything that takes too long. Is there a workaround?**

The behavior you remember was changed in Claude Code 2.0.19, released on October 15, 2025. From that version, long-running bash commands were automatically moved to the background instead of being killed. The release named one way to customize this: the `BASH_DEFAULT_TIMEOUT_MS` environment variable. An installation older than 2.0.19 predates auto-backgrounding, so if your long commands are still being terminated, start by running `claude --version` and comparing the result with that number.